**Could someone show me a minimal Go example of submitting a batch to Claude? I haven't used the bulk API before.**

In the Anthropic Go SDK, you create a batch for the Claude Message Batches API with `client.Messages.Batches.New`. Each entry in `Requests` has a `CustomID`, your own label for matching the result later, and `Params`, the request itself:

```go
batch, err := client.Messages.Batches.New(ctx, anthropic.MessageBatchNewParams{
    Requests: []anthropic.MessageBatchNewParamsRequest{
        {
            CustomID: "request-1",
            Params: anthropic.MessageBatchNewParamsRequestParams{
                Model:     "claude-opus-5-6",
                MaxTokens: 16000,
                Messages: []anthropic.MessageParam{
                    anthropic.NewUserMessage(anthropic.NewTextBlock("Summarize climate change impacts")),
                },
            },
        },
    },
})
if err != nil {
    log.Fatal(err)
}
fmt.Println(batch.ID, batch.ProcessingStatus)
```

Processing is asynchronous, so the return value describes the batch and doesn't contain the answers. Hold on to `batch.ID` for later calls, and read `batch.ProcessingStatus` to see its state.